**Am I right that Claude for Healthcare can pull structured fields from free-text notes and show where each came from?**

You are. That is the job of the `clinical-note-extract` skill in Anthropic's Claude for Healthcare plugin, listed for providers and researchers. It extracts structured data from clinical notes with span-level provenance, which ties extracted data to the span of note text it came from. The top-level README of the anthropics/healthcare repository also mentions null-safety in its description of the skill. The plugin is experimental and not validated for clinical use, so extracted data should not drive patient-care decisions without qualified human review.